Marta runs IT for a forty-person architecture studio. Staff already sign in to their drawing and invoicing tools through OneLogin, and she wants Claude to work the same way so nobody keeps a separate password. She also hopes accounts can appear and disappear automatically as people join and leave.

OneLogin can act as the identity provider for single sign-on (SSO) with Claude on Team plans, Enterprise plans, and Console organizations that have a parent organization. The automatic account management she wants is SCIM provisioning, where OneLogin creates, updates and deletes users in Claude. Its availability is narrower: only Enterprise plans and eligible Console organizations get it.

If the studio is on Enterprise, Marta can configure both SSO and SCIM. On a Team plan, she can set up SSO, skip SCIM, and use JIT provisioning instead.